**Cache-preserving changes cost a cent or two**

Changes that keep the prompt cache cost far less than changes that break it, according to Anthropic's October 2026 Claude Messages API test on a 101,000-token conversation (prompt side of one request, list prices). A mid-conversation system message and a per-message effort change each cost $0.020 USD on Claude Opus 5.5 and $0.010 USD on Claude Sonnet 5.5. For the cache-breaking alternatives, Claude Opus 5.5 paid $0.41 USD for a top-level effort change and $0.50 USD for a system prompt edit; Claude Sonnet 5.5 paid $0.20 USD and $0.25 USD.